**Connector sign-in lands on a tunnel address that won't load**

A member connects a Claude Enterprise MCP tunnel connector, and the browser is sent to a tunnel address that never loads. The remedy is a sign-in URL that members' browsers are able to open. How you supply it depends on the method you pick for Claude to find the OAuth endpoints. Under a Tunnel OAuth configuration, which is one such method, enter that URL in **Authorization endpoint**.